A pharmacist contributing to a protocol drew dosing details from the leaflet packed with the drug and from the manufacturer's own documents. She is unsure whether material that was never a journal article goes in the bibliography.

It does. Under heading 11, References, the clinical trial protocol template in the clinical-trial-protocol skill of Anthropic's anthropics/healthcare repository says to include citations to product information. Its examples are the manufacturer's Investigator's Brochure (IB), the package insert and device labeling.

For these documents the template gives a short rule: "Cite date accessed, version number, and source of product information." The pharmacist therefore adds an entry for the package insert and another for the brochure. Each records when she accessed the document, which version it was and where it came from.